**A placeholder where the guidance should be**

A code-review bot lets engineers read what a second model told its agent. With `claude-opus-5-6` in that role, the interface receives only this:

```json
[{"type": "redacted"}]
```

Nothing is broken. In Claude Managed Agents (beta), the advisor is a model the primary thread consults mid-turn, and whether clients can read its advice is that model's policy. The split mirrors the result variants of the advisor tool on the Messages API. `claude-opus-5-6` returns redacted results, so every client surface gets the placeholder while the agent reads the full advice server-side. Listing the advisor thread's events won't reveal it.

For readable text on the event stream, the developer needs a plaintext advisor such as Claude Opus 4.8. That may not be possible, since some agent models pair only with redacted-result advisors; the advisor tool's model compatibility information shows which. Amazon Bedrock has no advisor models.